**What does `[N non-text item(s) not shown]` replace?**

*Seeing this in tool results after Claude did a web search in Cowork. Did the capture fail?*

No, that entry is expected. In a Claude Compliance API local session transcript (Claude Enterprise only), tool results keep only their text. Non-text items, such as web search results or the output of the code execution tool, are collapsed into one such entry, where N is the item count, and the `tool_result` block gets `truncated: true`.

The request side remains visible. Find the `tool_use` block whose `id` matches the result's `tool_use_id`, then decode its `input`, a JSON-encoded string. It contains the search query or the code. You can tell what was searched or run, but not read the non-text items that came back.